The `System` property on a Claude API request in the C# SDK is typed `MessageCreateParamsSystem?`. That union holds either a `string` or a `List<TextBlockParam>`. Blocks in the list are ordinary `TextBlockParam` objects; a type called `SystemTextBlockParam` does not exist. For the list form, the implicit conversion requires the concrete `List<TextBlockParam>` type, and an array literal will not convert.

```csharp
System = new List<TextBlockParam> {
    new() { Text = "You answer questions about bicycle repair." },
},
```